A Claude Code plugin author can override which model a given slash command uses. Values such as "haiku", "sonnet" or "opus" are the examples given by example-plugin in the anthropics/claude-plugins-official repository, whose frontmatter reference words the purpose as "Override the model". The setting belongs in the command file's frontmatter, the block at the top that also holds `description`, `argument-hint` and `allowed-tools`, and the field's name is `model`.